**Two values that keep a long turn going**

An application finishing a lengthy Claude API answer needs two things from each response: whether it can continue, and what to send in order to continue. Both are in one object. Its `type` of `"available"` means another request can pick up the turn, so the application keeps resuming while it sees that value. Its `token` is what the next request carries. Under Resumable Messages, which is in beta, the object is `stop_details.resumption`, and the token is read from `stop_details.resumption.token`.

```json
"resumption": { "type": "available", "token": "Er0BCkYIBxgC..." }
```